A treasury analyst has drafted a rule to bundle a wallet's outgoing gas and fee entries and wonders whether it must be translated into another format before its impact can be measured.

No translation is needed. The tres-rollup-review skill in the TRES Finance plugin for Claude Code passes a candidate rollup rule's object verbatim as the `$rule` variable of the `subTransactionRollupRulePreview` GraphQL query, which counts the sub-transactions a rule would roll up. The object has the same camelCase shape as the create mutation: `internalAccountId`, `assetId`, and `platform`, `balanceFactor` and `fees` given as enum names such as `OUTFLOW` or `ONLY`. Any `methodIds`, `subtxType`, `minAmount`, `maxAmount` or identifiers on the rule are included too. For the analyst's rule, `balanceFactor` would be `OUTFLOW` and `fees` would be `ONLY`, which keeps only gas and fee sub-transactions.